After blocking nearly all outbound traffic from his agent's sandbox, a market analyst notices that the agent can still search the web, and he wonders whether his rules are broken. They are working as designed. In the Claude Managed Agents OpenShell demo from `anthropics/claude-quickstarts`, the sandbox is governed by NVIDIA OpenShell, an open source (Apache 2.0) runtime for agents. OpenShell denies file and network access that `policy.yaml` does not allow, enforces the policy outside the agent's process, and logs its network decisions. The policy covers the sandbox and nothing beyond it. The `web_fetch` and `web_search` tools and MCP servers run on Anthropic's side and never pass through the sandbox, so `policy.yaml` does not govern them. A `curl` command run inside the sandbox is subject to the policy, while a `web_search` call is not.